Felt Maps, a Claude marketplace plugin for mapping and analyzing geospatial data, lists six tools whose names refer to maps as a whole: `create_map`, `get_map`, `update_map`, `delete_map`, `list_maps` and `share_map`. Its tool list also includes `who_am_i`, which is the first entry, placed just ahead of the map tools.